**A locked Mac keychain gives `needs-auth`, right?**

*I've been handling this case in my Claude Agent SDK code for a while: if the login keychain on the Mac is locked, the MCP server comes back as `needs-auth`. Now I'm seeing `failed` in the same situation.*

What you remember was true before Claude Code v2.1.307. On those earlier versions, an MCP server was reported as `needs-auth` when a Mac's login keychain was locked. From v2.1.307, that case is reported as `failed`, the status used when Claude Code couldn't read its credential store. You can recognize it by the `error` in the server's `McpServerStatus` entry, which starts with `Couldn't read the stored credentials` or `A request to MCP server`. Under either status, the agent run proceeds without that server's tools.